"Building your first workflow with Cowork," a webinar from Anthropic, lasts 45 minutes. It has two parts: a live build-along, in which a personal weekly digest is built from scratch in Cowork, and then a Q&A. Anthropic says that the session will be most valuable to attendees who come with connectors ready to connect.